`AWS_ROLE_TO_ASSUME` is the variable that holds the ARN of the IAM role used by the Claude Security GitHub Action on Amazon Bedrock. That role is created for this job alone and trusts the GitHub OIDC identity provider. Its trust policy requires three `StringEquals` conditions, and every key starts with `token.actions.githubusercontent.com:`:

- `aud`: `sts.amazonaws.com`
- `repository_id`: the repository's numeric ID
- `sub`: each full subject, meaning `<subject>:pull_request` plus `<subject>:ref:refs/heads/<branch>` for each branch of a scheduled or manual scan

Here `<subject>` is the repository's OIDC subject prefix.